Owner access, the beta setting in Claude Enterprise that gives a custom role an Owner's admin permissions, can be turned on by anyone who manages Identity & Access. That includes turning it on for their own role. Because of this, Anthropic advises organizations to keep the Identity & Access permission to people they trust with it.